`expiresAt` behaves differently depending on how a PHP request reaches the Claude Files API. Through `$client->files` with no beta header (Anthropic PHP SDK 0.43.0 or later), the property, which holds a file's expiry time, is `null` for any file uploaded without an expiry. Requests that still send the older `files-api-2025-04-14` beta header receive the field only when an expiry has been set. The header-free route is the one to use.

```php
echo $file->expiresAt?->format(DATE_ATOM), "\n";
```